**Q: Most of our AI obligations come from customer contracts rather than statutes. My understanding is that the ai-governance-legal interview counts those too. Is that right?**

Yes. The cold-start interview that configures the ai-governance-legal plugin, in Anthropic's claude-for-legal repository, lists contractual requirements as part of a company's AI regulatory footprint. It asks whether enterprise customers require AI disclosures, impact assessments or AI-specific DPA (data processing agreement) terms.

A calibration question then places your team on a spectrum: "Some teams are in full compliance mode for one or more AI-specific regimes; others are focused primarily on contract commitments from enterprise customers. Where are you on that spectrum?" A team driven mainly by customer contracts sits at the second end and can say so.